Each `ClaudeModel` in Claude for Foundation Models, the beta Swift package that offers Claude inside Apple's Foundation Models framework, declares which effort levels its model takes. Five levels exist: `low`, `medium`, `high`, `xhigh`, and `max`. Any level that an app uses has to be one the model accepts. Support varies from model to model, and some models don't accept an effort setting at all.